Staff at a charity open their settings and see a brand entry titled `acme-design-system`, and the communications lead wants a friendlier label. The entry is a design system, a brand folder shared as a plugin in Claude Desktop on third-party (3P), and its title comes from the plugin's `.claude-plugin/plugin.json`:

```json
{
  "name": "acme-design-system",
  "displayName": "Acme Design System",
  "version": "1.0.0",
  "description": "The Acme brand."
}
```

`displayName` is the title that users see. When it's missing, they see the plugin's name instead, which explains the raw label. `name` has to be the same as the plugin's name in marketplace.json, so the admin adds `displayName` and leaves `name` alone. Each time the design system's files change, the admin should raise `version`.